**Lecture notes: a Claude response in Ruby is a list of typed blocks**

Setup takes two steps. The Anthropic Ruby SDK is published as the gem `anthropic`, so `gem install anthropic` puts it on the machine and `require "anthropic"` loads it. Requests go through an instance of `Anthropic::Client`.

```ruby
require "anthropic"

client = Anthropic::Client.new

message = client.messages.create(
  model: :"claude-opus-5-6",
  max_tokens: 16000,
  messages: [
    { role: "user", content: "What is the capital of France?" }
  ]
)

message.content.each do |block|
  puts block.text if block.type == :text
end
```

**Point 1: `content` is an array of different classes.** An entry, called a block, may be a TextBlock, a ThinkingBlock, a ToolUseBlock or another kind. This is why the program loops and tests instead of printing `message.content`.

**Point 2: `.text` belongs to TextBlock.** Calling it on any other entry raises NoMethodError. The `if` guard prevents that.

**Point 3: `.type` returns a Symbol.** The comparison is with `:text`. A String never equals a Symbol in Ruby, so `block.type == "text"` would skip every block.

**Point 4: reasoning and answer are read differently.** When thinking is active, the model's reasoning sits in blocks of type `:thinking` and is read with `block.thinking`. The answer sits in `:text` blocks and is read with `block.text`. A `case` replaces the guard when both are wanted:

```ruby
message.content.each do |block|
  case block.type
  when :thinking then puts "Thinking: #{block.thinking}"
  when :text then puts "Response: #{block.text}"
  end
end
```

Blocks of any other type match neither branch and are passed over.